**Q: I've sent maybe two sign-outs today and one returned 429. How low is the sign-out quota?**

Sign-out doesn't have a quota of its own. The beta Claude Enterprise endpoint `POST /v1/organizations/users/{user_id}/sign_out` counts against the rate limit that Admin API endpoints share, and a 429 means your organization is over that shared limit. Other Admin API traffic from your organization, such as a script that lists members, can therefore be what pushed you over.

Read the `retry-after` header on the response, which tells you when to try again, and resend then. The sign-out request is safe to retry.